A freelance ad producer, Tomás, needs a prompt layout he can reuse for placing a client's product into a creator's selfie while keeping the product's details true. The QuickDesign skill for Claude offers a model prompt for the `nano-banana-2` image-edit model, where `@Image1` is the creator's photo and `@Image2` and `@Image3` show the product:

```
Edit @Image1: add a beige low-top sneaker matching @Image2 / @Image3 exactly
in her right hand, held at chest level with the side profile facing the lens.
Keep her face, hair, outfit, jewelry, the room, and the lighting unchanged
from @Image1. Replicate the sneaker's stitching pattern, suede toe, and
gum sole pixel-faithfully from @Image2 and @Image3 — do not invent details.
```

It has three parts. The first names the addition and how it is held. The second lists what stays fixed from the selfie. The third ties the product's details to its photos and forbids invention. According to the skill, this edit wording leads `nano-banana-2` to modify the selfie in place, keeping its lighting and grain.